An agent that adjusts settings in video editing software keeps clicking just beside tiny toolbar icons. The team runs it on a 4K monitor and shrinks each screenshot before sending it to Claude.

When Claude's computer use tool clicks in the right area but misses the target, there are three likely causes: the target is very small, detail was lost while downscaling a 4K or larger source, or resizing distorted the aspect ratio.

The first remedy is `zoom`, one of the member tools of the `computer_toolset_20260801` toolset. The team should keep it enabled and implement it in their environment, so Claude can inspect a region at full resolution. They can also capture at a lower DPI or crop the screenshot to the relevant part of the screen. Whenever they resize, they should preserve the aspect ratio, so that the icons Claude sees are not stretched or squashed.